A session ID such as `sesn_011CZkZAtmR3yMPDzynEDxu7` tells `ant beta:sessions connect` (`ant` CLI 1.32.0 or later) which Claude Managed Agents session to attach to. The ID must belong to a session in your own workspace. It can be copied from any of three places: the response returned when the session was created, the output of `ant beta:sessions list`, or the Claude Console.

```bash
ant beta:sessions list
ant beta:sessions connect sesn_011CZkZAtmR3yMPDzynEDxu7
```